During a traffic spike, an application with backup models configured may receive a rate limit or overload error and expect another model to have stepped in. The Claude API does not switch models for those errors, and the application must send the request again itself. Switching through the `fallbacks` field happens solely on a refusal from a safety classifier, which is the one case that the server-side fallback beta covers.